**Why a new customer profile came out as an `application` profile**

Profiles created with no type specified become `application` profiles. For an organization that resells access to the Claude API, that isn't the type to use for a customer in Linked billing (beta), where a customer connects their Claude organization to one of your user profiles. A reseller has to state the type explicitly at the time it creates the customer's profile. The field that controls this is `access_type`, and the reseller's value is:

```json
"access_type": "passthrough"
```